**Reading the "Incompatible auth server" error**

While connecting Claude Code to a vendor's design tool, a junior developer named Chidi tries to sign in and gets this message:

```text
Incompatible auth server: does not support dynamic client registration
```

He retries a few times and wonders whether he mistyped something.

The message describes the server. The design tool is an MCP (Model Context Protocol) server, and some MCP servers don't support Dynamic Client Registration, the automatic OAuth setup in which Claude Code registers the client by itself. An error like this one means that the server requires pre-configured credentials.

Chidi's path is to create an OAuth app through the server's developer portal and note its client ID and client secret. He removes the existing entry with `claude mcp remove <name>`, adds the server again with those credentials, and then runs `/mcp` in Claude Code to follow the browser login flow.